**Zoho CRM lead conversion in the Small Business plugin**

Lead conversion in Zoho CRM, as described by the shared CRM-of-record reference in Anthropic's Small Business plugin (`small-business/shared/crm-of-record.md` in the knowledge-work-plugins repository), turns one lead into three records: a Contact, an Account and a Deal. Once that happens, the original lead leaves the open pool, meaning the set of leads still to be worked. Zoho keeps leads in its own `Leads` module, which is separate from contacts and is not a stage on a contact record.